**Q: I figured the smart thing is to load amendments and side letters into Kira together with the main agreements, so the tool sees the full picture. Is that what Anthropic's corporate-legal plugin recommends?**

It recommends the opposite. The ai-tool-handoff skill in the corporate-legal plugin of the claude-for-legal repository lists side letters and amendments among the things not to hand off to a bulk-review tool such as Luminance or Kira. Its reason is that they are context-dependent and the tools miss their interaction with the main agreement.

Two other categories are also kept back. One is bespoke or heavily negotiated documents. The other is anything where the question is "what does this mean for the deal" instead of "does this clause exist".